A product lead at a software startup must pick one AI model from several candidates and wants to see what criteria another company used. Panther, a security monitoring platform for the cloud, evaluated multiple AI models and selected Claude, according to Anthropic's Panther case study. Founder Jack Naglieri gave the reasons: "We selected Claude for its unmatched creativity and reasoning abilities in security rule writing, alert triage, and analysis." He added that "the model's contextual understanding and ability to process complex security scenarios stood out in our evaluation." These are Panther's judgments from its own comparison. In the same statement, Naglieri named Claude 3.5 Sonnet as the model Panther leveraged for more sophisticated analysis and Haiku for simpler summarization tasks.